Turning real captures of an app into store screenshots that can still be edited afterward is the job of AppScreens, a plugin in the Claude marketplace. The output targets both the App Store and Google Play. By the plugin's own description, the work runs from templates and benefit-led copy through visual iteration and localization, and it ends with validated exports and store uploads that have been approved.